**Does the memory store deletion event mean the content is already gone?**

*We deleted a huge agent memory store, and the Compliance API shows the event. Can I treat that as confirmation that every memory in it has been removed?*

Be careful with that conclusion when the store is very large. The activity type `platform_memory_store_deleted`, returned by `GET /v1/compliance/activities`, records that an agent memory store was deleted. For very large stores, however, removal of the memory content may complete asynchronously. The event can therefore be in your feed while the content removal is still finishing.

To pull these events, use the `activity_types[]` filter:

```
GET /v1/compliance/activities?activity_types[]=platform_memory_store_deleted
```